Rafael's company runs Claude through Claude Platform on AWS, and he is preparing his organization's own encryption key for a workspace. A colleague at another company mentioned an extra value needed when the key is checked, and Rafael cannot find his.

He does not have one. Anthropic's Terraform documentation for `anthropic_beta_workspace` explains that the customer-managed encryption key (CMEK) configuration, described in the CMEK integration guide, includes a separate value used during key validation unless the organization is on Claude Platform on AWS. On Claude Platform on AWS, the organization's own key is validated against the Workspace's own `compartment_id`, the identifier of its encryption compartment, at the moment the key is attached.

Order therefore matters for Rafael. If his key policy uses the compartment condition, he adds the Workspace's `compartment_id` to that condition before attaching the key.